Encrypting an Anthropic Workspace's stored data with a customer-managed encryption key (CMEK) depends on two things: the organization must have CMEK enabled, and a key configuration is created through the External Keys API. The Workspace then refers to that configuration by ID. To see which configuration a Workspace uses, read the `external_key_id` attribute that the Anthropic Terraform provider's `anthropic_workspaces` data source reports for it.